**Q: Does the applying-brand-guidelines example skill in claude-cookbooks give different rules for slides, spreadsheets and PDFs? I think it does.**

Yes, it does. The Document Standards part of its SKILL.md treats three formats separately. PowerPoint presentations get slide templates and layout rules, such as 0.5-inch margins. Excel spreadsheets get cell formatting standards and chart defaults, such as Acme Blue for the primary chart series. PDF documents get page layout and section formatting, such as 1-inch margins and main headings in Acme Blue at 16pt bold. Acme Blue (#0066CC) is the primary blue of Acme Corporation, the made-up company that serves as the skill's sample brand in the anthropics/claude-cookbooks repository.